**Do I have to set anything up before buying a Claude usage bundle?**

*New Pro subscriber here. I'd like one of the discounted prepaid bundles, but I've never changed any billing settings. Can I just buy one?*

One step comes first: usage credits must be enabled on your Claude account. Usage credits cover use beyond your plan's included limits, and a usage bundle is a discounted, pre-purchased amount of them. Setup guidance depends on your plan. Pro, Max, and Ultra subscribers follow the Help Center guide "Manage usage credits for paid Claude plans," while Team plans use "Manage usage credits for Team and seat-based Enterprise plans." After usage credits are on, you can purchase a bundle from Settings > Usage.